fakechat, the Claude Code plugin that offers a browser UI for testing the channel contract, needs one more step after installation. The user exits the current Claude Code session and starts a new one with the `--channels` flag pointing at the plugin:

```sh
claude --channels plugin:fakechat@claude-plugins-official
```

Without this channel flag, the fakechat server won't connect.